**Seeing each Claude message while tools run automatically**

In a tool-use conversation on the Claude API, something has to notice that Claude asked for a tool, execute it, return the output, and fetch the following message. You can have those steps done for you and still see every message as it arrives by looping over the SDK tool runner, which is in beta. Your loop body receives Claude's messages one at a time, while the runner performs the tool-use check, the tool execution and the sending of results.